**Decision Guide: Where to Look in the MCP Project**

Participants in the Model Context Protocol (MCP) project often have a question about people, authority or rules. Each question below has its own reference.

**"I have been contributing for a while and want more responsibility."** Turn to the Contributor Ladder, the guide for anyone who wants to take on a bigger role. It includes the Member role, with the requirements for membership in the `modelcontextprotocol` GitHub organization.

**"I need to understand who has the authority to make a given decision."** That is the subject of the Governance document, which covers who decides what. Use the Contributor Ladder for your own growth and Governance for decision rights.

**"I want the names of the people who maintain MCP right now."** Open `MAINTAINERS.md` in the specification repository, `modelcontextprotocol/modelcontextprotocol`. It lists the current maintainers.

**"I am about to let an AI agent file an issue."** Consult `AGENTS.md` in that same repository first. AI agents must follow it, and it limits when they can open issues and pull requests.

**"I am unsure whether behavior rules extend to a chat channel or a video meeting."** They do. The Code of Conduct holds in all MCP repositories, channels and meetings.

| Need | Reference |
|---|---|
| A bigger role | Contributor Ladder |
| Who decides what | Governance |
| Current maintainers | `MAINTAINERS.md` |
| Limits on AI agents | `AGENTS.md` |
| Behavior across the project | Code of Conduct |